**Q: Where do I paste my OAuth client ID in `mcp_servers` for the Claude Office add-ins?**

There's no such field; `mcp_servers` can't take a client ID that you registered in advance. On a third-party platform, connector sign-in depends on open registration: the metadata must include a `registration_endpoint` that accepts dynamic client registration (RFC 7591) for a public client with no secret.

If a server in `mcp_servers` doesn't offer open registration, give it a static credential in `headers` instead:

```json
[
  {
    "url": "https://tools.example.com/mcp",
    "label": "Internal tools",
    "headers": { "X-Api-Key": "sk-tools-xxxxx" }
  }
]
```

An entry with `headers` defaults to `discover: false`, so the add-in connects on load and shows no "Connect" button.